The Notion connector, available in the Claude marketplace, lists "Find answers in your workspace" as the first of its key features. According to the listing, the connector searches a workspace's pages and databases, and the answers that come back are grounded in the team's knowledge. Both kinds of Notion content, pages and databases, are named as covered by the search.